Finding creators who post about a particular niche, and keeping a shortlist of them, is a task a brand can do through a plugin in the Claude marketplace. The results carry no rating: names are ordered alphabetically and shown alongside each creator's public counts. The listing that describes this behavior is the one for Hermoso Creators & Affiliates.